**I'm feeding Claude a numbered assembly procedure, and sentence splitting doesn't match my steps. Can I decide the citation boundaries myself?**

Yes, with the custom content document type in the Claude API citations feature. It is meant for lists, transcripts, special formatting and cases that need more granular citations. Plain text and PDF documents get chunked into sentences, whereas custom content receives no additional chunking: every text block you provide is one chunk.

```json
{
  "type": "document",
  "source": {
    "type": "content",
    "content": [
      { "type": "text", "text": "1. Attach the legs. Tighten by hand." },
      { "type": "text", "text": "2. Turn the table upright." }
    ]
  },
  "citations": { "enabled": true }
}
```

Citations then refer to block indices counted from 0, so step 1 is block 0 and step 2 is block 1.